Fatima, a cloud engineer, wants to smoke-test Claude from a shell in her AWS environment. She has an AWS access key, secret key and session token, but no Anthropic API key, and the curl snippet a colleague sent uses a bearer token header.

A curl call to the Claude Messages API on Amazon Bedrock authenticates with AWS SigV4, which signs the request with AWS credentials instead of an Anthropic API key. She drops the `Authorization: Bearer` header and adds `--aws-sigv4`, `--user` and the `x-amz-security-token` header. The `Content-Type` and `anthropic-version` headers stay.

```bash
curl https://bedrock-mantle.$AWS_REGION.api.aws/anthropic/v1/messages \
    -H 'Content-Type: application/json' \
    -H 'anthropic-version: 2026-10-21' \
    --aws-sigv4 "aws:amz:$AWS_REGION:bedrock-mantle" \
    --user "$AWS_ACCESS_KEY_ID:$AWS_SECRET_ACCESS_KEY" \
    -H "x-amz-security-token: $AWS_SESSION_TOKEN" \
    --max-time 600 \
    -d '{
          "max_tokens": 1024,
          "messages": [{"content": "Hello, world", "role": "user"}],
          "model": "anthropic.claude-opus-5-5"
        }'
```

`$AWS_REGION` appears in both the URL and the signing string, and the model ID carries Bedrock's `anthropic.` prefix.